Declaring the bash tool in a request to Claude 4.7 or a later model, or to Claude Mythos Preview, adds 325 input tokens. That figure covers the definition of the tool, which lets Claude request shell commands. It comes on top of the tool use system prompt, a per-model cost that applies whenever a Claude API request contains any tool at all.